**Q: What did Canva's engineers make of Claude for coding?**

Their response was strongly positive, according to Anthropic's Canva customer story. It lists code generation among the key ways Canva employees use Claude and says engineers gave "overwhelming feedback about Claude's excellent capabilities" in writing and optimizing code. The feedback therefore covers both producing code and improving it. The story, which concerns Canva's use of Claude for Work, also credits code generation with boosting engineering productivity. It reports this as feedback from engineers and does not attach a benchmark figure or a specific Claude model version to it.